ClickHouse Agents, the Claude-powered feature built into the ClickHouse Cloud analytical database, handles a request in four parts. The agent interprets the user's intent, plans steps, calls tools, and returns the results to the user. The tools that it calls are the ones the user has configured.